**We've got a handful of RBAC Groups in Claude Enterprise and I've lost track of who is in which. Is there an API call that shows the people in a given group?**

There is. The Claude platform's organization API lists the members of an RBAC Group when you send a GET request to the group's `members` path:

```
GET /v1/organizations/rbac_groups/{rbac_group_id}/members
```

The request covers one group, identified by `{rbac_group_id}`, so you would call it once for each group you want to check. To see which RBAC Groups exist in the Claude Enterprise tenant in the first place, use `GET /v1/organizations/rbac_groups`.